**How to Install the Design Plugin and Run Your First Reviews**

This guide covers the Design plugin from `anthropics/knowledge-work-plugins`. The plugin was designed mainly for Cowork, Anthropic's agentic desktop application, and it also works in Claude Code. Its scope covers critique, design system management, UX writing, accessibility, research synthesis and handoff to developers.

**Step 1: Install it.** Two commands are needed. The first adds the marketplace, and the second installs the plugin from it.

```bash
claude plugin marketplace add anthropics/knowledge-work-plugins
claude plugin install design@knowledge-work-plugins
```

**Step 2: Ask for feedback on a design.** The plugin's workflows are slash commands, which you invoke explicitly. Type:

```
/critique
```

Then share a Figma link, a screenshot or a written description of the design. You get back structured feedback on four things: usability, visual hierarchy, consistency and accessibility. If the Figma MCP connector, the integration that links Claude to Figma, is connected, the command can pull designs directly.

**Step 3: Audit your design system.** The `/design-system` command can audit, document or extend a design system, working on its components, tokens and patterns. To run an audit, type:

```
/design-system audit
```

Claude reviews the component library for consistency, completeness and naming conventions, and produces a report with specific improvement recommendations. Without an integration, you describe your system yourself. With the Figma MCP connected, the command can audit the component library through Figma.